**The agent loop in five steps**

The agent loop is the cycle that turns separate Claude API calls into an agent. Its simplest implementation has five steps:

1. Send Claude a message with tools available.
2. Claude responds with either a final answer or a request to use a tool you defined.
3. Your code executes that tool.
4. You send the result back to Claude.
5. Repeat for as long as the stop reason is `tool_use`.

The stop reason is the value on each response that says why Claude stopped. `end_turn` signals that Claude is done, and any other value also ends the loop.